**Decision guide: choices to make when running `/new-sdk-app`**

The `/new-sdk-app` slash command builds a new Claude Agent SDK application in TypeScript or Python. It ships in the agent-sdk-dev plugin within Anthropic's claude-plugins-official GitHub repository. Besides language and tooling, four decisions shape the session.

**Should you pass a name?** The `[project-name]` argument is optional, so both of these forms work:

```bash
/new-sdk-app my-project-name
/new-sdk-app
```

With the first form, the value in `$ARGUMENTS` is taken as the project name and Claude is instructed to skip that question. With the second, you are asked for a name. A name that is sufficiently detailed also removes the later question about agent type.

**Which kind of agent?** If the question comes up, the command suggests three examples.
- Choose a coding agent for work like SRE, security review or code review.
- Choose a business agent for customer support or content creation.
- Choose a custom agent if neither fits, and describe your use case.

**Where should the code start?** Pick the minimal "Hello World" example for the smallest beginning. Pick the basic agent if you want common features included. Pick the specific example to get code based on your own use case.

**Do you want a `.claude/` directory?** This step is optional. Claude is told to offer the directory, which is meant for agents, commands and settings, and to ask whether you would like example subagents or slash commands.